Unauthorized actions, denial-of-service attacks and access to sensitive data are the potential harms when anyone can send fake webhooks to a Zoom Team Chat bot's endpoint. That is possible whenever the server does not check that requests really come from Zoom. For this reason, the Webhook Architecture guide in the Zoom plugin for Claude labels one practice "CRITICAL": verifying the webhook signature, always.